**From tools to agents at Magnific**

Even a 15-second launch video passes through several kinds of generative model on its way from brief to storyboard, images, video clips and soundtrack. An orchestration model is the one that coordinates those steps and calls the tools. Magnific's move to Claude concerns that role.

Magnific is an AI creative platform based in Málaga, Spain, which relaunched from Freepik in April 2026. It combines image, video, audio and 3D models from many providers with professional collaborative workflows, custom agents and a library of more than 250 million assets. Over a million subscribers pay for it.

Francisco Castro, Magnific's VP of Engineering, described the limits of the company's earlier orchestrators in Anthropic's case study. They "were fine for single-step prompt rewriting but struggled with long, multi-step creative tasks," he said. "They lost track of the brief across turns, called the wrong tool, or stopped before the job was done."

Castro framed the change in these terms: "The latest shift is from tools to agents. That needs a strong reasoning and tool-use model at the centre, and that's where Claude came in." Enterprise customers set brand constraints for every asset, and earlier orchestrators slipped on them. By his account, newer Claude models, whose versions he did not name, changed this "with reliable tool use over long sessions and much stronger instruction following."

The product built on Claude is the Magnific Agent, which carries enterprise teams from a brief to finished assets within one conversation. Claude does the reasoning while the agent plans the steps, selects the generation models, calls Magnific's image, video, audio and upscaling tools, reviews what comes back and iterates.